A paralegal at a litigation firm spends her mornings pulling facts together for a case her team keeps in Epiq AI. She also works in Claude, and she wonders whether she can see that case information there without switching back and forth.

The Epiq AI plugin addresses this. It is listed in the Claude marketplace at claude.com/marketplace/plugins/epiq-ai. According to its listing, the plugin accelerates fact research in legal and compliance matters, and it does so by surfacing Epiq AI™ project and matter information directly in Claude. Her case is what legal teams call a matter, so its information is the kind the listing describes. To get the plugin, she opens the marketplace page and selects "Add to Claude", which opens in a new tab.